**Q: My manager wants a worst-case number for what one PDF summary can cost us on the input side. We use Claude Opus 5.5. How would I give her one?**

Set an input token limit and enforce it, and the limit becomes your cap. The Claude API prices input per million input tokens, and the models overview page gives that price for each model. With a limit of 200,000 tokens, the input of one request to Claude Opus 5.5 costs no more than about a fifth of the model's price per million input tokens. Enforce it by calling `client.messages.count_tokens()` with `model="claude-opus-5-5"` and sending only requests under the limit. This cap covers the request's input, not Claude's answer.